A retired machinist has a rough number for his taxes but doesn't feel comfortable going further alone. He would like a person who does this for a living to take his questions.

The Intuit TurboTax plugin for Claude includes a route to that kind of help. Its listing in the Claude marketplace says, "When you're ready for expert help, connect with trusted tax pros." A tax pro here is a tax professional, and the listing's summary line calls them "live tax experts."

The listing presents this as a step that follows the estimate: users start with the tax estimator and connect with a pro when they are ready. One of the plugin's three listed tools is named `expert_search`. He gets the plugin by choosing "Add to Claude" on the listing.